`/bug-hunt` is one of the five slash commands in Living World Kit Lite for RPG Maker, a plugin for Claude published by oasis-b. The command has two jobs according to its description: it finds bugs in the RPG Maker project, and it explains how to fix each one in the RPG Maker editor.